Some notifications from an MCP server are tied to no particular request and need a channel of their own. On a legacy Streamable HTTP connection, one that predates the 2026-07-28 revision of the Model Context Protocol, the client provides that channel by opening a separate `GET` once `initialize` is done. This is the standalone notification stream. You will not see it in the MCP Inspector on a modern (2026-07-28) connection, because that era never opens one.